**Does 401 mean my key needs more scopes?**

*I'm about to create a key with broader permissions because the Claude Compliance API answers 401 Unauthorized.*

Scopes are a different problem: a missing scope or the wrong key type shows up as 403 Forbidden. A 401 concerns the key's own status. The Compliance API returns it when the key is not recognized, has been deactivated, or has expired.

Work out which of those three applies, then re-enable the key or replace it. Resend only after that. A 401 is not a status to retry, so a job that receives one should stop sending requests with that key until someone has re-enabled or replaced it.